**Q: Our team has edited the same Claude Managed Agents agent a bunch of times, and I've lost track of what happened when. Is there a way in Java to pull its history, ideally with timestamps?**

Yes, list the agent's versions. Each update that changes a Managed Agents agent creates a new version, and the Java SDK's beta `versions()` service lists them by agent ID. Adding `.autoPager()` lets you walk through all of them in an ordinary for-each loop:

```java
for (var version : client.beta().agents().versions().list(agent.id()).autoPager()) {
    System.out.println("Version " + version.version() + ": " + version.updatedAt());
}
```

Every item offers `version.version()`, which identifies the version, and `version.updatedAt()`, which tells you when it was updated. In this snippet `client` is the Anthropic client and `agent.id()` is the ID of the agent you are inspecting.